"How do I tell whether my translation instructions help or hurt?" asked a compiler engineer preparing to port a command-line tool. He also wondered whether his agents would follow them once the real run began.

The Claude Code Migration Kit answers both questions in Step 2, with two exercises. In the bakeoff, two translators work in separate contexts. One follows the rulebook, the document that decides every translation question once, and the other never learns that the rulebook exists. A diff inspector then turns every difference between their outputs into a verdict on a rule.

The pilot addresses his second worry. It runs the production pipeline exactly as the later fan-out of parallel translation will run it, and it is graded on obedience to the rules, not on the quality of the output. Both exercises are described in `prompts/03-stress-test.md`.